Developers message Andre when their sessions sit waiting for a machine, and that is currently his only warning system. He would like to see the line forming before anyone complains.

Andre administers a Claude Code self-hosted environment (public beta on Team and Enterprise plans) with the on-demand orchestrator, the optional process that starts runners as sessions queue. The orchestrator exports two series for backlog:

- `claude_code_self_hosted_orchestrator_pool_pending_sessions` gives queue depth. The word `pool` in the name refers to the environment.
- `claude_code_self_hosted_orchestrator_queue_circuit_broken_sessions` should trigger an alert whenever it is above zero.

```text
claude_code_self_hosted_orchestrator_queue_circuit_broken_sessions > 0
```

He can graph the first and alert on the second. Both belong to the `orchestrator_*` family, which exists only where the on-demand orchestrator runs. A fixed fleet without one has neither series, and its backlog is checked on the environment's **Activity** tab on the **Cloud environments** admin page.